**Q: The extension my MCP server implements just got absorbed into core. Do I still have to advertise its identifier for the feature to count?**

Not for requests on the new revision. SEP-3392, the Model Context Protocol's Extension Lifecycle process (created 2026-09-25), says a promoted feature joins the core protocol in a specific revision, called R, for example `2027-01-01`. Once R is released, any request that declares R or a later revision gets the feature as core behavior, whether or not the extension identifier is advertised. A server responding under R or later therefore does not need to advertise the extension or respond with it.

This holds only after R is released and only for requests declaring R or later. A request that declares an earlier revision is still governed by the extension's final revision.